**Q: I'm looking through the Caffeine connector's tool list and want the ones for conversations and build sessions. How do I recognize them?**

Look for the `caffeine_chat_` prefix, which the chat and session tools in the Caffeine connector for Claude share. They include:

- `caffeine_chat_start_session`
- `caffeine_chat_resume_session`
- `caffeine_chat_detach_session`
- `caffeine_chat_watch_session`
- `caffeine_chat_send`
- `caffeine_chat_reply`
- `caffeine_chat_submit_form`
- `caffeine_chat_session_status`
- `caffeine_chat_session_transcript`
- `caffeine_chat_tail`

Four more carry the same prefix: `caffeine_chat_active_sessions`, `caffeine_chat_list`, `caffeine_chat_session_feed` and `caffeine_chat_url`. Caffeine is an AI app builder, and its marketplace listing says the connector lets Claude refine apps by conversation and follow live build sessions.